Giving two Model Context Protocol (MCP) servers the same identifier breaks a rule of Claude's beta MCP connector, and so does leaving a server without a toolset or aiming two toolsets at it. Each entry of the Messages API's `mcp_servers` array needs an identifier of its own, and exactly one MCP toolset in the `tools` array must cite it. The identifier is the server's `name`, and the toolset cites it in `mcp_server_name`:

```json
{"type": "mcp_toolset", "mcp_server_name": "example-mcp"}
```